**Q: Writing a fresh system prompt for a Claude model with thinking. Include a "reason step by step" line as insurance?**

Leave it out of the first draft. Thinking is the work Claude does before it answers, and it already handles what a "think step by step" instruction asks for, so that line isn't needed on the Claude API when thinking is in use.

Start without it and read the answers you get. Should they turn out shallow, raise effort first. Effort sets how many tokens Claude spends on the whole response, including how often and how deeply it thinks. Steering the thinking from the prompt is the step after that.